**Q: I assume I have to run the CircleCI MCP server on my own machine before Claude can see my pipelines. Correct?**

No. The CircleCI MCP Server is a remote server, and CircleCI hosts it. It connects Claude directly to your CI/CD pipelines. What you get is a conversational interface to the same data you would normally reach through the CircleCI CLI (its command-line tool) or the CircleCI dashboard: pipelines, workflows, jobs and artifacts. So the information Claude draws on is the information you already look at in those two places, reached by asking questions in a chat instead of typing commands or clicking through pages.